**Code review: a reconnect handler for Claude Managed Agents**

The change under review merges a session's event history with its live Server-Sent Events (SSE) stream after a dropped connection. It uses the Python SDK's beta sessions API:

```python
history = client.beta.sessions.events.list(session_id=session_id)
stream = client.beta.sessions.events.stream(session_id=session_id)

seen = set()
for ev in history:
    seen.add(ev.id)
    yield ev
for ev in stream:
    if ev.id not in seen:
        yield ev
```

**Swap the first two lines.** The stream must be open before history is fetched. It delivers only what is emitted after it opens, so an event emitted between the history fetch and the stream opening could appear in neither.

**Check `processed_at`.** A history event that lacks this field is still waiting in the queue. The stream will send it after processing, but this code has already put its ID in `seen` and would discard that copy. Skip the event entirely.

**Record stream IDs too.** The second loop should add each new ID to `seen`.

Corrected version:

```python
stream = client.beta.sessions.events.stream(session_id=session_id)
history = client.beta.sessions.events.list(session_id=session_id)

seen = set()
for ev in history:
    if not ev.processed_at:
        continue
    seen.add(ev.id)
    yield ev
for ev in stream:
    if ev.id not in seen:
        seen.add(ev.id)
        yield ev
```

**Guard the consumer.** History includes old tool calls, and `seen` starts empty on each reconnect. The code that runs tools must leave alone any call that already has a result, and any call that the client's own record marks as started. It should answer the calls that remain.